**Q: `client.beta.memory_stores` fails in my TypeScript service. I copied it straight from a Python snippet, so shouldn't it match?**

The SDKs follow different naming. Creating a Claude Managed Agents memory store (public beta) is spelled like this in each language:

- Python: `client.beta.memory_stores.create(...)`
- TypeScript: `client.beta.memoryStores.create({...})`
- Go: `client.Beta.MemoryStores.New(ctx, ...)`

For TypeScript, change the snake_case `memory_stores` to camelCase `memoryStores` and pass an object. Go differs further: the names are capitalized, the method is `New` and not `create`, and `ctx` is the first argument. All three create the same kind of object, a workspace-scoped collection of small text documents that persists across sessions, with an ID prefixed `memstore_`.